`arxiv_search` is the retrieval tool of the Claude agent in the Claude Cookbook tutorial "Claude RAG agents with LangChain v1" (March 14, 2024, Python, pinecone-client 3.1.0). It works in three steps: embed the query with `embed`, a LangChain `VoyageEmbeddings` object; search the Pinecone `index` for the top five matches with their metadata; and join each match's stored `text` into a single string separated by blank lines.

```python
xq = embed.embed_query(query)
out = index.query(vector=xq, top_k=5, include_metadata=True)
results_str = "\n\n".join([x["metadata"]["text"] for x in out["matches"]])
return results_str
```